**I figured "Access Transparency" meant a log of everyone who touches our data, including our own admins. Should I filter on `anthropic_access` to see what my team did?**

That filter would miss your team entirely. Access Transparency on Claude Platform is about human access by Anthropic personnel, and `anthropic_access` is written when an Anthropic employee views your retained covered content. What your own organization does is outside its scope.

Your API calls, your admins' actions and your Compliance API reads are instead covered by the standard event types of the Compliance API Activity Feed. Both kinds of record live in that same feed, so to review your team's activity, look at the standard event types and leave `anthropic_access` for views by Anthropic staff.